To keep Claude off a former reseller's web properties, a mattress brand's developer blocked `example.com`, then noticed that the rule said nothing about `shop.example.com` or `eu.cdn.example.com`. In the Claude Tag API, a beta for Claude Enterprise organizations, such a rule is a domain entry, and a plain host in it matches that one host only.

The wildcard form covers the rest. `*.example.com` matches every host under `example.com` at any depth, so it catches both the one-level and the two-level name. It leaves out `example.com` itself, which means that swapping one form for the other would drop the main site from the rule. Since a request has to fit only one item of the `hosts` list, a single entry can hold both forms:

```json
{
  "match": {"hosts": ["example.com", "*.example.com"]},
  "action": {"type": "block"}
}
```